Testing a Claude Code plugin that is already installed calls for a name target instead of a path. Pass `name` or `name@marketplace` to `claude plugin eval` (Claude Code v2.1.269 or later), or `name@skills-dir` if it is a skills-directory plugin:

```bash
claude plugin eval my-plugin
```

The plugin and its eval cases are read either in place or from the installed copy. Look for the output in the directory you ran the command from, under `./evals/results/`. With `--eval-dir`, that location becomes `./<dir>/results/`.